**Giving an Anthropic TypeScript client its tracer provider directly**

*I was under the impression that the SDK can only find an OpenTelemetry provider through `trace.setGlobalTracerProvider`. True?*

That isn't the only route. The Anthropic TypeScript SDK also accepts a tracer provider, the OpenTelemetry object that holds your span processors, as a client option named `openTelemetry.tracerProvider`:

```typescript
import Anthropic from "@anthropic-ai/sdk";
import {
  ConsoleSpanExporter,
  SimpleSpanProcessor,
  TracerProvider,
} from "@opentelemetry/sdk-trace";

const provider = new TracerProvider({
  spanProcessors: [new SimpleSpanProcessor({ exporter: new ConsoleSpanExporter() })],
});

const client = new Anthropic({ openTelemetry: { tracerProvider: provider } });
```

Remember that a `TracerProvider` registers no propagator. For the SDK to send the `traceparent` and `baggage` headers, a propagator is registered separately with `propagation.setGlobalPropagator(...)`.